`tab_opened` entries appear in `state_changes`, the side-effect list of a `browser_state` block in the Claude API's browser use tool (`browser_toolset_20260801`). Add one for each tab that the call opened and that is still open at completion. Its `tab_id` must also be listed in `tabs`:

```json
{
  "type": "browser_state",
  "tabs": [
    { "tab_id": "tab-1", "title": "Documentation", "url": "https://example.com/docs", "active": true },
    { "tab_id": "tab-2", "title": "Pricing", "url": "https://example.com/pricing" }
  ],
  "state_changes": [{ "type": "tab_opened", "tab_id": "tab-2" }]
}
```

With no side effects to report, drop `state_changes` entirely, because an empty array is rejected.